Two engineers at a greenhouse-sensor company share on-call duty, and only one of them deployed the Kubernetes stack for their Claude Enterprise MCP tunnel. The other asks what has to be written down and what has to stay untouched.

The chart version and the chart digest get recorded beside `values.yaml`, since every later change to the install requires both.

These Secrets stay in place:

* `tunnel-connect`.
* `tunnel-ca` or `tunnel-tls`, for as long as `values.yaml` names it. The first holds the team's certificate authority (CA) under **Your own CA**, and the second holds the proxy's certificate under **Your own server certificate**.
* `mcp-tunnel`, with a setup token or **Your own CA**, because it holds the CA key that renews the server certificate.

This `values.yaml` block is one that names `tunnel-tls`:

```yaml
certificates:
  serverCertSecret: tunnel-tls
```